**`unclassified_call_count`**

`unclassified_call_count` counts connector tool calls that have no trusted read-only annotation, in the Claude API's Get Connector Usage endpoint (`GET /v1/organizations/analytics/connectors`; Claude Enterprise plan, `read:analytics` scope). Such calls are common for two reasons: the read-only annotation is optional in the MCP (Model Context Protocol) spec, and it is discarded when connector access controls are active. The field shows how much of the day's classified activity the split between `read_call_count` and `write_call_count` actually covers.